What `read:compliance_org_data` allows on an Enterprise Admin API key falls into two parts. Within the Compliance API, this scope reads organization metadata (names, types, roles, and groups), effective settings, and security posture. Outside it, the scope lets the key call every `GET` endpoint of the Plugins API and every `GET` endpoint of the Connectors API, which is in beta. Both parts carry the same condition: the Compliance API must be on.